A procurement manager vetting AI consultancies has one test: does the firm use the technology in its own daily work before selling it to clients?

The cloud consultancy Caylent answered this question in Anthropic's case study of the company. "We became our own first customer before we built anything for anyone else," the team said. Caylent reported that more than 85% of its 900-plus-person company used Claude daily, with Claude Code as the primary development environment.

Its concrete example is DevBench, an internal harness that Caylent built for large engineering backlogs. By Caylent's account, DevBench compresses hundreds of hours of effort into 10 to 20. The route to Caylent Accelerate, the agentic delivery system it runs for customers, started with this internal use. DevBench later became available to customers of ACE, Caylent's Anthropic Consulting and Engineering practice.